The latency equation splits the wait for a completed Claude API task into terms, and profiling ends by naming the largest of them. The claim comes with its evidence, which may be drawn from the application's timing logs, its code or a billed baseline run. If the evidence includes no timing, the finding has to avoid looking like a measurement, because figures in seconds come only from timing.